**Questions and answers: a channel's settings in Claude Tag**

*Where do I change how Claude acts in a particular Slack channel?*
On that channel's Configure page. With Claude Tag, which is Claude in Slack, any reply from Claude in a channel has a **Configure** link in its footer. Follow it from a reply in the channel that you want to adjust, because the page tailors Claude's behavior for that channel.

*Claude joins conversations when nobody tagged it. Which setting covers that?*
Look for **How Claude participates** on the Configure page. It determines whether Claude posts replies in the channel without an @-mention, which are called automatic replies. The same setting is the one to check if you want Claude to respond without being tagged.

*How do I see which plugins the channel has?*
Open the **Tools and access** tab and find the **Plugins** card, which lists them.

*Can I add a plugin myself?*
Yes, from that same card, unless an admin has restricted editing to admins.

*A teammate sees cards on Tools and access that I don't. Why?*
That teammate has probably been made a channel manager for the channel. For a channel manager, the **Tools and access** tab also contains an **Access bundles** card and a **GitHub repositories** card, and both can be edited there.

*Do these settings reach other channels?*
The Configure page concerns the one channel. Standing rules that should cover many channels go in **Workspace instructions** or **Slack instructions** in Claude Tag admin settings, which an organization Owner writes, or a Claude Tag admin for a workspace.